Before deciding whether he can afford new tires this month, a delivery driver wants to see where he stands overall. His cash, his card, a purchase he is paying off later, a few investments and a little cryptocurrency all have separate balances, and he is tired of checking each one.

The OnePay integration in the Claude marketplace covers this case for OnePay customers. According to its listing, a user who connects Claude to OnePay can view balances across five OnePay account types: Banking, Credit Card, Pay Later, Invest, and Crypto. The listing also says that OnePay gives Claude real-time access to the data "so you can review your financial life in one place."

The driver connects through the "Add to Claude" link at claude.com/marketplace/plugins/onepay and then asks Claude about his balances across all five.